A service that standardizes on pino can collect the Anthropic TypeScript SDK's messages in the same log stream, with one trade-off: only the text of each message is printed, so headers and bodies won't be there. Set pino's level to `"debug"`, because its default hides debug messages, and derive a child named `Anthropic`:

```typescript
import pino from "pino";

const logger = pino({ level: "debug" });
const client = new Anthropic({
  logger: logger.child({ name: "Anthropic" }),
  logLevel: "debug" // Send all messages to pino
});
```

The client option that receives the child is `logger`.